# Worked example: going beyond the typed surface of the Anthropic Python SDK

The Anthropic Python SDK is typed for the documented Claude API. Nested request parameters are TypedDicts and responses are Pydantic models, which is why editors can auto-complete calls and display documentation. Setting `python.analysis.typeCheckingMode` to `basic` makes VS Code show type errors as well. The library remains usable when you need something undocumented.

**Case 1: an endpoint with no SDK method.** The client exposes HTTP verbs directly, including `client.get` and `client.post`. Here `/foo` stands in for an undocumented path:

```python
import httpx2
from anthropic import Anthropic

client = Anthropic(max_retries=0)

response = client.post(
    "/foo",
    cast_to=httpx2.Response,
    body={"my_param": True},
)

print(response.json())
```

Options configured on the client, such as retries, are respected for these requests. The `max_retries=0` setting above disables retries for this call too.

**Case 2: an extra parameter on a documented method.** Three request options carry additional values: `extra_query`, `extra_body`, and `extra_headers`. The placeholder `my_param` is sent like this:

```python
message = client.messages.create(
    max_tokens=1024,
    messages=[{"role": "user", "content": "Hello, Claude"}],
    model="claude-opus-5-6",
    extra_body={"my_param": True},
)
```

**The risk in case 2.** An `extra_` value wins over a documented parameter that has the same name. If an end user could supply the dictionary given to `extra_body`, that user could replace a documented parameter your code had set. For security reasons, pass only trusted input data to these options.